**Briefing: The Extended Event of Code with Claude**

**What it is.** Extended is a second event that Anthropic attached to Code with Claude, the company's series of developer events.

**Why it was added.** According to Anthropic, more people wanted to attend Code with Claude than the available space could hold. The company gave that excess demand as its reason for creating the additional event.

**Who it is for.** Extended is just for two groups: independent developers and early-stage founders.

**What is on the program.** Three formats make up the event. There are founder stories, there are builder deep-dives, and there are laptops-open workshops that come from Anthropic's Applied AI team.

**When and where.** Anthropic scheduled an Extended event in each city that hosts Code with Claude, always one day after the main event there:

- San Francisco: May 7
- London: May 20
- Tokyo: June 11

**How Anthropic positions it.** The company explains the relationship between its two events in a pair of sentences: "Code with Claude is where you hear what's new. Extended is where you see it in the wild." In Anthropic's framing, then, the first day in each city is for hearing what is new, and the second day, reserved for independent developers and early-stage founders, is for seeing it in use.